Someone placing Claude Sonnet 5.5's 57.2% next to a published leaderboard entry would be mixing numbers that do not line up. Anthropic states that its scores on this research benchmark are not comparable with the leaderboard. The grading differed from the original: the benchmark normally uses another judge, while Anthropic applied the rubric protocol with Claude Opus 4.6, and a judge built by Anthropic may lean toward the house style. The benchmark in question is DeepResearch Bench II (Li et al., 2026).